Scribd, Inc. initially explored other options for generating document metadata, including open source alternatives, but chose Claude for its combination of quality, cost-effectiveness and scalability. "Claude was the right mix of everything," said John Strenio, a Data Scientist at Scribd, in Anthropic's case study, which does not name the model version. He added: "It was competitive in our experiments, and from the data scientist's perspective, one of the big factors was the ability to perform a large volume of inference in a very short amount of time."